**Q: I share a plugin with five colleagues in Claude. Do I re-share after each edit? Also, one of them shouldn't have it anymore.**

Re-sharing isn't necessary. In a Claude Team or Enterprise organization, when you save a new version of a skill or plugin you own, everyone it's shared with gets the update automatically at next use.

As the item's owner, you can revoke someone's access at any time, so you can remove that colleague whenever you like. If a recipient leaves the organization, their access is removed automatically and you don't have to act. This applies to items shared between users; items published to the organization library are managed by the organization.